**Questions and Answers: Watching Rivals and Rankings with Ubersuggest in Claude**

*How does the Ubersuggest plugin for Claude help identify competitors?*
The plugin, which is listed in the Claude marketplace, includes competitor research. According to its listing, it finds organic competitors, meaning sites that compete in unpaid search results. It also compares keyword overlap and uncovers the pages that drive those competitors' traffic. One of the plugin's tools is named `competitors`.

*Can it show who ranks for one particular keyword?*
Yes. That is the job of SERP analysis, named for the search engine results page. For a given keyword, the plugin shows who ranks and attaches page-level metrics. It also gives an estimated click distribution, and `estimate_serp_clicks` is among the plugin's tools.

*What if a user wants to follow rankings over a longer period?*
Projects and rank tracking serve that purpose. A user can create a project, add tracked keywords and competitors to it, and check ranking positions over time. Suggested SEO (search engine optimization) opportunities are available for review too.

*Which tools relate to projects?*
The tool list includes `create_project` and `get_project`, along with `add_project_keywords` and `add_project_competitors`.

*How do these three features differ?*
Competitor research answers which sites compete organically and which of their pages bring traffic. SERP analysis centers on a keyword and the pages that rank for it. Rank tracking adds time, since it lets a user check positions for tracked keywords repeatedly within a project.